**When a Claude Enterprise group can be deleted through the API**

As long as a directory is connected, the Claude API will not delete an RBAC Group that an identity provider provisioned, which is a group whose source type is `"scim"`. This limit applies to the beta operation for removing a group entirely, which sends the DELETE method to the group's own path and is named Delete RBAC Group.

```
DELETE /v1/organizations/rbac_groups/{rbac_group_id}
```